**Does every tool Claude uses appear as `anthropic.tool_use`?**

No, that OpenTelemetry name is narrower than it sounds. An `anthropic.tool_use <tool>` span records each use of a server tool on the Messages API, or of a tool from the agent toolset in Claude Managed Agents. MCP tools and application-defined tools have their own prefixes, `anthropic.mcp_tool_use` and `anthropic.custom_tool_use`. Who runs an agent toolset tool depends on the environment. The Claude API runs it, unless the session uses a self-hosted sandbox, where the environment worker does. In the self-hosted case the span comes from the worker in the Anthropic SDK and not from the API.